`step_up_authentication_failed` is a Claude Compliance API activity type, returned by `GET /v1/compliance/activities`, which records that an additional identity check failed. Two fields describe the attempt. `method` is the verification method the user attempted, and its value is `"device_key"`, `"webauthn"` or `"unspecified"`. `reason` says why the attempt failed, and its value is `"challenge_rejected"`, `"verification_failed"` or `"unspecified"`. The response object is named `StepUpAuthenticationFailed`.